**Q: Python setup steps for the ElevenLabs voice assistant in claude-cookbooks?**

For the ElevenLabs <> Claude cookbook, move into the `third_party/ElevenLabs` directory of the claude-cookbooks repository, create a virtual environment (an isolated set of Python packages) named `venv`, and activate it. The activation command depends on the operating system.

```bash
cd /path/to/claude-cookbooks/third_party/ElevenLabs

python -m venv venv

source venv/bin/activate  # On macOS/Linux
# OR
venv\Scripts\activate     # On Windows
```

Install the dependencies with the venv activated:

```bash
pip install -r requirements.txt
```

In the cookbook's sequence, getting the ElevenLabs and Anthropic API keys and adding them to a `.env` file comes between activating the environment and installing the dependencies.